**`PreToolUse` deferral and Claude Code traces**

A `PreToolUse` hook can defer a tool call in Claude Code, leaving the tool to re-run when the session is resumed. For its beta tracing, Claude Code saves the trace context of the turn in which the deferral happened. On resume, the tool's spans join that earlier turn's trace. They become children of the turn's `claude_code.interaction` span, the root span opened by the prompt that started the turn.